**How far one domain proof reaches for Linked billing**

Proving `example.com` in the Claude Console covers that hostname plus subdomains such as `auth.example.com`, and the proven state lasts. To work out which name counts for a Linked billing app (Claude Platform OAuth, beta), take the homepage's hostname and drop a leading `www.` if there is one. The result is what the platform calls the app's domain: `https://www.example.com` as homepage yields `example.com`.